The namespace should be empty, but a weather alert service's final check still shows pods from a setup attempt that failed months ago. After removing the Helm install of an MCP tunnel in Claude Enterprise, a failed setup Job or its pods can linger. One command clears the Job along with its service account, role, role binding and network policy objects named `mcp-tunnel-setup`:

```bash
kubectl delete job,sa,role,rolebinding,netpol -n mcp-tunnel \
  --field-selector metadata.name=mcp-tunnel-setup
```

An install under another name uses that name in place of `mcp-tunnel`. On Argo CD, an object may refuse to go away even then. In that case, open it, for example with `kubectl edit`, and take out its `argocd.argoproj.io/hook-finalizer` finalizer.